Out of habit, a developer on a real-estate listing assistant tags every container image `latest`. He is about to do the same for the agent stack that he is hosting on Kubernetes.

Self-hosted Claude Managed Agents needs a different tag. Both of its Helm charts expect images tagged with the release's version, which is the part of the release archive's name after the `v`. He builds and pushes three images himself, from the archive's top directory, with `PLATFORM` set to the architecture of his nodes and `REGISTRY` set to a registry that the cluster can pull from:

```bash
REGISTRY=us-docker.pkg.dev/my-project/cma
TAG=1.2.3
PLATFORM=linux/amd64

docker buildx build --platform "$PLATFORM" -f kubernetes/server/Dockerfile -t "$REGISTRY/cma-server-image:$TAG" --push .
docker buildx build --platform "$PLATFORM" -f kubernetes/dispatcher/Dockerfile -t "$REGISTRY/cma-dispatcher:$TAG" --push .
docker buildx build --platform "$PLATFORM" -t "$REGISTRY/cma-sandbox:$TAG" --push kubernetes/sandbox
```

The sandbox build differs from the other two: it has no `-f` flag and uses `kubernetes/sandbox` as its build context.